An engineer is building an internal admin screen where teammates edit the credentials their support agent uses. She needs to decide which form fields are editable and which are greyed out.

The credentials live in a Claude Managed Agents vault, the store that holds secrets for sessions, and the platform draws this line for her.

| Can be updated | Immutable |
|---|---|
| Secret values | `mcp_server_url` |
| `display_name` | `secret_name` |
| `injection_location` (environment-variable credentials only) | `token_endpoint`, `client_id` |

`injection_location` controls whether the secret is substituted into request headers, bodies, or both. A teammate can therefore rotate a key, relabel it, or switch off body substitution with `{"body": false}` on the existing credential.

The four immutable fields should be read-only on her screen. Changing any of them means archiving the credential and creating a new one.